Which mistake is worse for a wine-pairing app hunting for a cheaper Claude API setup: testing a model tier that turns out useless, or skipping one that would have won?

The staircase walk over model tiers and effort levels makes the two mistakes unequal. Wrong inclusion costs little. The entry probe is that tier's cheapest cell, at low effort. A fail is informative too, because lower tiers are presumed to fail at the same effort, which prunes a whole column.

Wrong exclusion produces no warning. The only recovery path is the on-fail extension trigger: if the top row's low-effort cell fails and that row's passing cells price near the excluded tier, the walk probes the excluded tier's low-effort cell, projected at matched effort, before stopping. Otherwise the error goes unnoticed, so the developer keeps a doubtful tier in the grid.